Tomasz switches devices all day. He codes at a desk in the morning, reviews specs in a browser on a borrowed office computer after lunch, and thinks of fixes on the train home with only his phone. He assumed that handing coding work to Claude remotely required one particular app.

Claude Code cloud sessions, which run on cloud infrastructure and work with his GitHub repositories, have four starting points. He can start one from Claude Desktop, from Claude Code on the web at claude.ai/code, or from Claude Mobile. At his desk, he can also launch one from the terminal:

```
claude --cloud
```

On the borrowed computer the browser address is the natural choice, and on the train Claude Mobile lets him start the fix before he forgets it.